**Measuring Claude API latency on a tight budget**

Repeating runs across a full eval costs money, and some budgets can't hold the repeats needed to expose measurement noise. The test can still go ahead on fewer tasks, with a weaker claim at the end: the result indicates which way the Claude API workload's latency moved and shouldn't be quoted as a figure. The method is to use a slice of the eval and label the result a direction.